`strictPluginOnlyCustomization`, a managed-only Claude Code setting, takes one of two kinds of value. Setting it to `true` locks every customization surface. Setting it to an array locks only the surfaces named, chosen from `"skills"`, `"agents"`, `"hooks"`, and `"mcp"`. In this `managed-settings.json`, skills and hooks are locked while agents and MCP servers remain unlocked:

```json
{
  "strictPluginOnlyCustomization": ["skills", "hooks"]
}
```